**Does disabling a single built-in tool in Claude Managed Agents need a tool ID, a type, anything like that? I'd like the smallest object that works.**

Two fields do it. Put an object in the `configs` array of the `agent_toolset_20260401` entry, which is the built-in toolset in the agent's `tools` list. Its `name` says which tool you mean, and `"enabled": false` turns that tool off. Here it is for `web_search`:

```json
{
  "type": "agent_toolset_20260401",
  "default_config": { "enabled": true, "permission_policy": { "type": "auto" } },
  "configs": [
    { "name": "web_search", "enabled": false }
  ]
}
```

Each further tool you want off gets its own two-field object, such as `{ "name": "web_fetch", "enabled": false }`. The entry goes in the body of `POST /v1/agents`, sent with the beta header `anthropic-beta: managed-agents-2026-04-01`.